`anthropic_beta_claude_tag_slack_channel`, the Anthropic Terraform provider's resource for a Slack channel set up for Claude Tag, has two required arguments. `slack` holds Slack's own identifiers for the channel, `channel_id` and `workspace_id`. `settings` holds the channel's own settings. The documented example uses sample IDs:

```terraform
resource "anthropic_beta_claude_tag_slack_channel" "example_beta_claude_tag_slack_channel" {
  slack = {
    channel_id   = "C0456EFGH"
    workspace_id = "T0123ABCD"
  }
  settings = {
    enabled      = true
    instructions = "Keep replies short."
  }
}
```